A budgeting app's team has revised the financial analysis folder it uploaded for Claude. The developer wants to publish the revision and run a request against exactly that revision.

The folder is a custom Agent Skill, and the Claude Skills API gives every new version its own ID. In the Python SDK, `client.skills.versions.create()` uploads the full directory and returns an object whose `id` goes in the `version` field of the Messages request's `container`. The code execution tool is also listed, because Skills require it.

```python
from anthropic.lib import files_from_dir

client = anthropic.Anthropic()

new_version = client.skills.versions.create(
    skill_id="skill_01AbCdEfGhIjKlMnOpQrStUv",
    files=files_from_dir("financial_skill"),
)

response = client.messages.create(
    model="claude-opus-5-6",
    max_tokens=4096,
    container={
        "skills": [
            {
                "type": "custom",
                "skill_id": "skill_01AbCdEfGhIjKlMnOpQrStUv",
                "version": new_version.id,
            }
        ]
    },
    messages=[{"role": "user", "content": "Use updated Skill"}],
    tools=[{"type": "code_execution_20250825", "name": "code_execution"}],
)
```